**Getting unstuck in a build-it-yourself agent workshop**

A participant who is stuck on an unfinished piece of the Research Desk app has three kinds of help. The stub's own comment describes the shape of the code to write. The `solutions/` directory holds the completed version of every stubbed file. For those following along in Claude Code, the `/workshop` command brings up a coach bundled with the exercise, which explains each change while making or guiding it. This help exists because Anthropic's Research Desk workshop for Claude Managed Agents is build-it-yourself: every act opens by completing its numbered stubs, marked `TODO(workshop-N)`, before anything is run.